Out walking the dog, Lena, a freelance developer on a Max plan, wonders which config file sets a client site's cache time. She wants to text the question and get an answer from her real files.

A Claude Code channel, an MCP server that pushes messages into a running session, can act as a chat bridge for Telegram, Discord, or iMessage. The reply returns in the same chat while the work runs on her machine. For Telegram, she creates a bot with BotFather and runs:

```
/plugin install telegram@claude-plugins-official
/telegram:configure <token>
```

She opts the plugin in with `--channels`, messages the bot, and runs `/telegram:access pair <code>` with its pairing code. The plugin requires Bun, and her session must stay open.

Channels are a research preview, unavailable on Amazon Bedrock, Google Cloud's Agent Platform, or Microsoft Foundry; Team and Enterprise organizations must enable them.